**Several intervals missed, one run delivered**

Imagine Claude spends a long stretch on one request in Claude Code while a recurring prompt comes due several times. Once Claude is idle, that prompt fires a single time. Now imagine the session was closed and later resumed: the restored recurring task replays nothing and waits for its first due time after the resume, shifted by jitter like other runs. Both outcomes follow from one limitation of session-scoped scheduled tasks, which is that missed fires are not caught up.